Priya maintains a small assistant that answers questions about her company's shipping options. After every prompt change she reads a dozen answers by eye and guesses whether things got better. She wants help setting up proper measurement instead of guessing.

The DeepEval plugin in the Claude marketplace, at claude.com/marketplace/plugins/deepeval, is aimed at this kind of work. Its listing describes it as "Skills for adding DeepEval evaluations, tracing, datasets, Confident AI reports, and iterative improvement loops to AI applications." That covers five things she could add to her assistant: evaluations, tracing, datasets, reports in Confident AI, and loops for improving the application round after round.

To get it, Priya opens the listing and uses its "Add to Claude" button, which opens in a new tab.